**Setting an output format with a template**

When a skill should return its results in a particular shape, its author can write that shape into the skill as a template. How tightly the template binds is a choice, and it should fit what the skill needs: exact for rigid formats, looser where the content calls for adaptation. The skill-creator skill in Anthropic's GitHub repository anthropics/financial-services calls this approach the Template Pattern and describes it in its reference file `output-patterns.md`.